**What is `AsAny()` for, and why does it appear twice?**

*Reading Go code that streams from Claude. `AsAny()` shows up on the event and again on something called `Delta`. Redundant?*

Each call answers a separate question. In the Claude API Go SDK, `AsAny()` lets a type switch identify the concrete type of a streamed value. The first call, `event.AsAny()`, establishes whether the event is an `anthropic.ContentBlockDeltaEvent`. The second, on that event's `Delta`, establishes whether the delta is an `anthropic.TextDelta`, whose `Text` field holds the chunk of text.

```go
event := stream.Current()
switch eventVariant := event.AsAny().(type) {
case anthropic.ContentBlockDeltaEvent:
    switch deltaVariant := eventVariant.Delta.AsAny().(type) {
    case anthropic.TextDelta:
        fmt.Print(deltaVariant.Text)
    }
}
```

This block runs inside the `for stream.Next()` loop of a stream from `client.Messages.NewStreaming`.